# Decision guide: how far the Claude Code sandbox protects against deletions

Claude Code inspects `rm` and `rmdir` for critical paths, the protected directories such as the filesystem root and your home directory. Sandboxing is a separate layer in which the operating system limits where Bash commands can write. These cases show what to choose.

**You worry about deletions that the check doesn't catch.** Turn on sandboxing, since its limits apply whether or not the check recognizes a command. A missed command gets no special treatment, and an allow rule, `bypassPermissions` mode, or the sandbox's auto-allow mode can approve it without asking. Deletion commands other than `rm` and `rmdir` fall outside the check altogether.

**You need the working directory itself to survive.** The sandbox doesn't guarantee that, because sandboxed commands can still delete it.

**You use allow rules or `bypassPermissions` together with the sandbox.** Choose strict sandbox mode. In the default setup a sandboxed command can be tried again outside the sandbox, and either of those two can approve the second attempt with no prompt. Strict sandbox mode removes the retry.

**You're considering auto-allow mode.** This sandbox mode approves Bash commands without a prompt, and its reach extends past missed commands. It can also approve some removals that the check does recognize when they sit in an inline script, which is a script handed to a shell with `-c`, as in `bash -c 'rm -rf ~'`. That exception doesn't apply in plan mode, and from v2.1.345 it doesn't apply in auto mode.